**I have a `mem_...` ID. How do I see what's in it?**

*First week with Claude Managed Agents. A teammate sent me a memory ID and the store it belongs to. What's the Python call to print the text?*

Use `retrieve`, giving the memory ID first and the store as the `memory_store_id` keyword:

```python
mem = client.beta.memory_stores.memories.retrieve(memory_id, memory_store_id=store.id)
print(mem.content)
```

A memory is one text file inside a memory store, the public beta feature that lets an agent keep information across sessions. No extra option is required to get the text, since `retrieve` defaults to `view="full"`, which includes content. The `view` parameter matters mainly on list endpoints: `memories.list` defaults to `"basic"` and returns metadata only. If `client.beta.memory_stores` is missing from your client, upgrade to the latest SDK release.